**Knowing who spent it and on which Claude product, in one query**

A manager in a Claude Enterprise organization sees one person's monthly total and asks which products it came from. The answer needs identity and product in the same row. Crossing identity with another dimension like this, for cost or for usage, is a motive for replacing the legacy Claude Enterprise reports with the Usage and Cost Analytics API (beta). In the Python SDK:

```python
import anthropic

client = anthropic.Anthropic()

rows = client.beta.organization.analytics.cost.list(
    starting_at="2026-09-01T00:00:00Z",
    ending_at="2026-10-01T00:00:00Z",
    actor_types=["user_actor"],
    group_by=["actor", "product"],
    limit=100,
)
```

The dimensions that identify the requester are named `actor` and `actor_type`.